A continuous-improvement engineer is asked why repairs take so long when the technicians swap parts quickly. She suspects the hours go somewhere other than the wrench work.

The `breakdown-to-next-report` skill in Anthropic's Claude for Manufacturing plugin is built on the same view. Its stated rationale is that every minute a machine is down the plant is not producing, and that the largest component of MTTR (mean time to repair) "is usually not the repair; it is working out what is actually wrong." The skill takes on that diagnostic part: it has Claude read the evidence and rank likely causes for the technician. It then makes sure the answer "does not evaporate before the morning meeting" by folding the diagnosis and its downtime into the next production report. It does this by chaining `breakdown-diagnosis` into `daily-production-report`.